# Design note: the safety checks on Claude Code's temp directory

At startup on macOS and Linux, Claude Code creates a private temp directory called `claude-<uid>`, where `<uid>` is the user's numeric ID. It goes under the system temp directory unless `CLAUDE_CODE_TMPDIR` points somewhere else. For uid 501 with `/tmp` as the base, the path is `/tmp/claude-501`.

Something may already exist at that path, so Claude Code inspects it before using it. If the entry fails a check, or if the directory can't be created at all, Claude Code writes the failure to stderr and exits with code 1. No session starts.

Three refusals come out of these checks:

| Message contains | What Claude Code suspects | Recovery |
| :- | :- | :- |
| `is not a directory` | The entry may be a symlink planted by an attacker | Remove the symlink named in the error, not the target it points to, then start again |
| `is owned by uid 502, expected 501` | Another user may have created it first | Set `CLAUDE_CODE_TMPDIR` to a directory you control and leave the refused path as it is |
| `is not readable` | The mode may have been altered, or a path component denies search | Run `chmod 0700` on the named directory, or remove it, then start again |

The `CLAUDE_CODE_TMPDIR` override is the answer for a foreign owner, and it also works as a way out of every other temp-directory failure. Because Claude Code then builds `claude-<uid>` under the location you chose, the refused entry needs no changes:

```bash
export CLAUDE_CODE_TMPDIR="$HOME/claude-tmp"
mkdir -p "$CLAUDE_CODE_TMPDIR"
claude
```